`stop_details.fallback_credit_token` is populated on a Claude API refusal (fallback credit beta) only if six conditions hold together:

- The model supports fallback credit.
- The request read cached tokens or produced output that another model can continue.
- Any extra conditions for the refusal's category are met.
- The request is outside a batch.
- The refusal didn't follow a tool call that failed to match your schema.
- `resumption` isn't turned on.

If any one fails, this field and `fallback_has_prefill_claim` are `null`. A request with `resumption` resumes on another model instead.